**Q: My understanding is that in the Small Business plugin, late-payment replies and attached contracts each get routed out of the inbox to their own skill. Have I got that right?**

Yes. In Anthropic's Small Business plugin, the inbox-manager skill triages email and sends those two kinds to different places. When a customer replies about an overdue invoice, the thread goes to `invoice-chase`, which owns the collection thread and the payment arrangement. When an email has a contract, NDA, MSA, or agreement attached, it goes to `contract-review`, which flags non-standard terms and produces a redline (a marked-up version showing proposed changes). Each handoff also gets a line in the owner's digest, so the owner can see where the email went.